**`anthropic-beta` and `anthropic-version` on Archive Session Thread**

The `anthropic-beta` and `anthropic-version` headers have identical values in every example request for Archive Session Thread, the Managed Agents beta endpoint that archives a thread within a session:

```
anthropic-version: 2026-10-21
anthropic-beta: managed-agents-2026-04-01
```

The pair appears unchanged in the Claude API example, the Claude Platform on AWS example and the Google Cloud (Anthropic managed) example. Hosts and authentication differ among those three requests.